Keeping remote video elements in step with participants in the Zoom Video SDK for Web means handling three cases. When someone turns video on, the app awaits `stream.attachVideo(userId, VideoQuality.Video_360P)` and appends the element it gets back to a container. When that person turns video off, it awaits `stream.detachVideo(userId)`. Both cases are signalled by `peer-video-state-change`, whose payload gives the `userId` and an `action` of 'Start' or 'Stop'. The third case, a participant leaving, is handled in `user-removed`:

```javascript
client.on('user-removed', (payload) => {
  stream.detachVideo(payload.userId);
});
```